**Decision guide: can your account use a Claude promotion?**

Find the description that matches your account.

| Your situation | Promotion status |
|---|---|
| You have never had a paid Claude plan | You are in the group that coupons and promotions are generally available to: first-time users of a paid plan |
| You have an active paid subscription | Ineligible |
| You had a paid subscription earlier but have none now | Ineligible |
| You subscribe through an App Store (iOS or Android) | Promotions can't be used at this time |

**If you have never paid.** Claude coupons and promotions are generally intended for people trying out a paid plan for the first time, which describes your account.

**If you pay now or paid before.** These are the two situations reported by the error "This promotion is not available for your account." Seeing it tells you that the account is ineligible as either an active or a past paid subscriber. An active subscriber is already beyond the first-time trial that promotions are generally meant for.

**If you pay through an App Store.** Promotions are unavailable to iOS and Android App Store subscribers at this time. Should you prefer a direct Claude subscription, cancel the App Store one and subscribe again once your current subscription term has ended.